A newsroom's article-tagging worker runs for weeks without a restart. Its developer, knowing that the identity tokens from Idira Secure Workload Access (SWA) are short-lived, added a timer that rebuilds the Claude client so that it picks up a fresh one.

With Workload Identity Federation, that timer has nothing to do. The workload's SWA token, a JWT-SVID, is exchanged for an Anthropic access token, and the Anthropic SDK obtains the JWT-SVID again whenever another access token is required. Where it looks depends on the setup:

* **Token file:** the SDK rereads the file at `ANTHROPIC_IDENTITY_TOKEN_FILE` each time. spiffe-helper replaces that file's JWT-SVID before it expires.
* **Token provider:** the SDK calls the provider each time. The provider is a function, passed to the SDK, that fetches the JWT-SVID from the SWA Agent.

In either setup, the tagging worker builds its client once and keeps using it.